**Can I remove a single built-in check from the security-guidance plugin?**

*One of the stock warnings doesn't matter for my project, and I have a pattern of my own that I'd like Claude Code to flag instead.*

You can add your pattern, but you can't remove the stock check on its own. The security-guidance plugin has three review layers: per file edit, end of turn, and commit or push. Built-in checks cannot be removed individually. What you can do is disable a whole layer, and each layer can be disabled independently of the others. Every layer can also be extended with your own rules. For the per-edit layer, which is a pattern match on the content Claude writes, put your custom patterns in a `security-patterns.yaml` file.